**We run Claude Code on Amazon Bedrock. Do I need to set something to hide /install-github-app from our developers?**

On Amazon Bedrock there is nothing to do. Claude Code already hides `/install-github-app` when it uses a third-party provider, meaning Amazon Bedrock, Google Cloud's Agent Platform, or Microsoft Foundry. If some of your developers don't go through one of those providers, the environment variable `DISABLE_INSTALL_GITHUB_APP_COMMAND` hides the command for them when set to `1`. A `settings.json` file can carry it under the `env` key so that it applies on every launch:

```json
{
  "env": {
    "DISABLE_INSTALL_GITHUB_APP_COMMAND": "1"
  }
}
```